Failure details for a dynamic workflow run come in a single shape in Claude Managed Agents (beta): a `type` that classifies the problem and a `message` that describes it. A Python formatter written for that shape needs no special cases:

```python
def format_error(error):
    return f"{error['type']}: {error['message']}"
```

It can be called in two places. One is `result.error` on a `workflow_run.status_ended` event whose `result.type` is `"error"`, such as a `timeout_error` once the run's lifetime has passed. The other is the `error` field of the `workflow_run.error` event.